Suppose 10,000 developers share 4 egress addresses and sign in to a Claude apps gateway at an even pace over one hour. That works out to 2,500 people on every address and roughly 420 in any 10-minute window. Doubling 420 and rounding up produces 1,000, which becomes the `max` of both sign-in limits in the gateway's `rate_limits` block:

```yaml
rate_limits:
  device_authorization: { max: 1000, window_seconds: 600 }
  device_verify: { max: 1000, window_seconds: 600 }
```